An embedded developer is building his own wireless gadget for the Claude desktop apps and would like to read working code for how messages and files arrive over Bluetooth. He opens Anthropic's claude-desktop-buddy repository, which contains ESP32 firmware for an example desk pet.

Three files under `src/` cover communication:

```
  ble_bridge.cpp — Nordic UART service, line-buffered TX/RX
  data.h         — wire protocol, JSON parse
  xfer.h         — folder push receiver
```

`src/ble_bridge.cpp` implements the Nordic UART service over Bluetooth Low Energy (BLE), buffering transmit and receive by line. `src/data.h` handles the wire protocol and JSON parsing. `src/xfer.h` is the receiver for folder push, the transport for sending a folder to the device.

He doesn't need any of this code to build his own device. The repository's `REFERENCE.md` documents the wire protocol: the Nordic UART Service UUIDs, the JSON schemas and the folder push transport.